Marisol looks after the servers at a small radio station. Her Claude Code shortcut runs a shell line and puts the result into the prompt, and she wonders what it does when that line fails, prints nothing, or prints far too much.

Claude Code slash commands run bash through the !` syntax, which includes the output in the prompt. The testing guide in the plugin-dev plugin's command-development skill (anthropics/claude-plugins-official) recommends trying these edge cases:

```markdown
# Commands that might fail
!`exit 1`
!`false`
!`command-that-does-not-exist`

# Commands with special output
!`echo ""`
!`cat /dev/null`
!`yes | head -n 1000000`
```

The first group covers failure, including a program that does not exist. In the second group, `echo ""` and `cat /dev/null` give empty output, while `yes | head -n 1000000` gives a very large one. Together they cover Marisol's three questions about her command.